A PDF on disk reaches Claude's file storage from TypeScript in three moves: open it as a stream with `fs.createReadStream`, wrap the stream together with the type `application/pdf`, and send it. The response reports the new file's ID in `id` and its size in `size_bytes`. The wrapper is `toFile`, and the Files API call is `client.files.upload`, used without a beta header on SDK 0.119.0 or later.

```typescript
import Anthropic, { toFile } from "@anthropic-ai/sdk";
import fs from "fs";

const client = new Anthropic();

const manual = await client.files.upload({
  file: await toFile(fs.createReadStream("manual.pdf"), undefined, {
    type: "application/pdf",
  }),
});

console.log(manual.id, manual.size_bytes);
```